Hana, a tech lead, is reviewing a junior developer's Model Context Protocol (MCP) server for looking up recipes. The test notes list twelve good calls with their exact results. For bad calls, the notes say only "fails, as expected," with no record of what came back.

The MCP Inspector's recommended workflow asks for more: when testing the edges, verify that the server's errors are as intentional as its successes. Hana asks the developer to open the Inspector's web client and provoke failures with invalid inputs, missing required prompt arguments and concurrent calls. For each one, the developer reads the rendered result and the Protocol tab beside it, then confirms that the error is the one the server was meant to return. If the server uses HTTP, the same review runs under both protocol eras, `legacy` and `modern`.